**Am I right that the SciSpace plugin for Claude works without a login and doesn't touch my files?**

Yes on both counts, according to the SciSpace listing in the Claude marketplace. The listing describes the plugin as read-only: SciSpace searches its own public index of papers and does not access your files or accounts. On logging in, its wording is "No sign-in needed." The listing also states that every result links back to the original paper, and the purpose it gives for those links is that you can verify what SciSpace returned.